# How to Draft an MCP Working Group Charter Under SEP-2149

SEP-2149, the MCP Group Governance and Charter Template, is a Final process proposal for the Model Context Protocol community, created 2025-01-15. It is kept as a historical record of the accepted design, so later changes are not reflected in it. A Working Group (WG) is an MCP group that produces concrete deliverables such as SEPs, implementations and code. These steps cover four parts of a WG charter.

1. **Write Scope in three parts.** In Scope enumerates responsibilities. Out of Scope states explicitly what the group does not handle, which guards against mission creep. Related Groups names other Working Groups or Interest Groups whose work intersects and describes the overlap.
2. **Fill In Scope under four headings.** List the spec sections or SEPs the WG owns, the SDK components or reference implementations, the cross-cutting concerns that need coordination with other groups, and the documentation responsibilities.
3. **Add the Leadership table.** Give each Lead a row with Role, Name, Organization, GitHub handle and Term. What Leads must do and who qualifies is already set by the governance rules.
4. **Define Authority & Decision Rights.** Every WG must state which decisions it can make and at which authority level. Interest Groups make no binding decisions and can omit this part.
5. **Complete Deliverables & Success Metrics.** Track Active Work Items in a table and add Success Criteria, meaning measurable outcomes for the WG.

The work item table has this shape:

| Item | Status | Target Date | Champion |
| - | - | - | - |
| SEP-XXX: Name | Draft/Review/Approved | Date | Name |

An Interest Group tracks no formal deliverables, though its charter may list current discussion topics or planned outputs such as problem statements and recommendations.